One signed block can stand in for a run of earlier messages on the Claude API. The steps, as released in beta on September 14, 2026, were these:

1. At a time you choose, send the messages to the Messages API with the top-level `compaction` parameter and the `compact-2026-09-04` beta header. This request can run in the background.
2. Take the signed `compaction` block from the response. It summarizes what you sent.
3. On later requests, put that block first, in place of those messages.

The feature is called on-demand compaction.